The business-pulse skill from Anthropic's Small Business plugin has a short rule for a business with two accounting ledgers connected: "read both, total from one." Claude is told to ask which ledger is the source of record and to say which one in the Appendix of the pulse report. Totals for cash, revenue, and AR (accounts receivable) come from that ledger. The second ledger supplies only what it uniquely holds.